For a review meeting, the lead on a city-council minutes search tool was asked to bring "all the ways to make it faster." Her tool makes one Claude API call per question, with a long fixed prompt and a short answer.

Latency levers are chosen by workload shape, meaning where the wait sits, and most won't earn a place on any one workload. A short list with a reason beside each lever serves the meeting better than a complete one. A long prompt read again on every call points to prompt caching with static content first, then trimming what the task doesn't use. Message threads are skipped for one-call tasks. Her own interest also counts: if she is curious about a lever, that is enough to add it, and if she doesn't want one, that is enough to leave it off.